**Is `--force-conflicts` OK to use? Helm is rejecting my self-hosted Claude Managed Agents upgrade over the replica count field.**

It's the right fix under one condition: `.spec.replicas` must be the only field that Helm reports in conflict. Read the error carefully to confirm that, and then repeat the identical command with `--force-conflicts` added.

As for the cause, a conflict on `.spec.replicas` means that the most recent change to the number of replicas came from something other than Helm. This advice covers that single field only, so it doesn't apply when the error lists other fields as well.